Two contractors split a project: one writes the server that offers message templates, the other writes the app that displays them. In testing, the app shows only part of a long catalog, and the server stumbles on malformed input. The Model Context Protocol (MCP), version 2026-07-28, assigns recommendations to each side for prompts, its term for these templates.

Servers SHOULD validate prompt arguments before processing them, which addresses the malformed input. Clients SHOULD handle pagination for large prompt lists: a `prompts/list` response can include a `nextCursor`, and the request accepts a `cursor` parameter, so the app needs to read beyond the first page. Both parties SHOULD respect capability negotiation. On the server side, support for prompts is declared through the `prompts` capability, whose `listChanged` flag tells the client whether notifications about list changes will be emitted.